A startup founder describes his product only as an AI heart monitor and is asked whether it is meant for hospital or home use. He answers home use and later wonders where that reply was saved.

The question belongs to Step 2.6 of initialization in the clinical-trial-protocol skill, found in Anthropic's anthropics/healthcare GitHub repository. These optional discovery questions are asked only when the initial information is unclear, ambiguous or missing critical details. Answers go into the `discovery_clarifications` object of `waypoints/intervention_metadata.json`. It can hold `phase` (for drugs), `setting` (e.g., hospital, home, ambulatory), `mechanism`, `comparator` (e.g., placebo, standard of care, active control) and `additional_details`.

Only fields actually clarified through Step 2.6 are included, so if that was his one question, the object could look like this:

```json
"discovery_clarifications": {
  "setting": "home"
}
```

When no questions were asked, the object can be omitted or left as an empty `{}`.